An automation engineer at an investment boutique has a folder of modeling scripts on her laptop. She needs Claude to use them through the API, and her setup script has to tell her clearly whether the handover worked.

The folder must be uploaded as a custom skill, a self-made expertise package for Claude. The Claude Cookbook notebook "Building custom Skills for Claude" (October 15, 2025) does this in Python with `create_skill`, which is the notebook's own helper function. It takes the Anthropic client, the folder path as a string and a display name:

```python
result = create_skill(client, str(modeling_skill_path), "Financial Modeling Suite")

if result["success"]:
    modeling_skill_id = result["skill_id"]
    print(result["latest_version_id"])
else:
    print(f"Upload failed: {result['error']}")
```

A successful result carries `skill_id` and `latest_version_id`, while a failed one carries `error`. She should keep the `skill_id`, because later message requests identify the skill by that value.